**Q: I edit a lot of footage. I figured the only video job in the Adobe for Creativity plugin was changing dimensions. Can't it cut anything down?**

Resizing is not the only video use. The Claude marketplace listing for Adobe for Creativity also includes "Quick Cut your videos," and it illustrates that use with a request for a short highlight reel:

"Create a 30-second highlight reel from this video."

The sample prompt specifies a length, 30 seconds, and the kind of result wanted from an existing video. Resizing appears separately in the listing, with the example "Resize this video for YouTube shorts." Video is one of four areas covered by the Adobe Creative Cloud tools that the plugin brings together, alongside images, vectors, and design.